**The `tunnel_token` field of `BetaTunnelToken`**

`tunnel_token` is a string field of the `BetaTunnelToken` object in the Claude API's Tunnels API. It contains the connector token used to run the tunnel, and it must be treated as a credential. The object is the response of Reveal Tunnel Token, `POST /v1/tunnels/{tunnel_id}/reveal_token`. The Tunnels API is in research preview, requires the header `anthropic-beta: mcp-tunnels-2026-06-22`, and may change without a deprecation period.